A 400 and a 404 point to different mistakes when a request names the organization whose plugin marketplace it wants to read. A malformed identifier, one matching neither the UUID form nor the `org_` prefix, produces the 400. The 404 comes back when the organization lies outside the children of the key's parent, or lacks Plugins API availability. These responses belong to `organization_id` on Get Plugin Marketplace (`GET /v1/organizations/plugin_marketplaces/{marketplace_id}`), in the Claude Enterprise-only beta Plugins API of the Claude API.